Some work belongs to a whole team, and the people on that team need to stay informed about it. For such work, Anthropic offers a way to delegate to Claude in the open: a team member tags Claude in Slack, and colleagues remain in the loop. The product built for this open, team-level delegation is Claude Tag, which brings Claude into the team's Slack workspace.